Four activities make up the training side of a Claude Cowork rollout: recruiting department champions through a champion program, sequencing each cohort's learning through an enablement program, handing out Anthropic's self-paced courses, and studying the AI Fluency behaviors that show what fluent use looks like. Claude Academy groups the resources for all four under the heading "Train your team."